**New to the Claude Python SDK. I asked Claude for a JSON moderation verdict, so can I pass the response object straight to `json.loads`?**

Not directly. The JSON sits inside a text block in `response.content`, where `response` is the result of `client.messages.create`. Take the first text block and parse its `text`:

```python
import json

text_block = next(block for block in response.content if block.type == "text")
assessment = json.loads(text_block.text)

contains_violation = assessment["violation"]
violated_categories = assessment.get("categories", []) if contains_violation else []
explanation = assessment.get("explanation") if contains_violation else None
```

This assumes your prompt asked for only a JSON object with `violation`, `categories` and `explanation`, without markdown or code fences. The last two fields are read only on a violation. Otherwise they default to `[]` and `None`.